**Natural-language company search in Harmonic**

Harmonic, available to add to Claude from the Claude marketplace, lets users find companies that match specific criteria by describing them in natural language. Its tool list includes these two entries:

```
search_companies_natural_language
typeahead_company_name
```

The listing gives both tools by name only and does not show their parameters.